**Found an old Bedrock key with no expiration date. It's dead by now, right?**

*Someone made it for a Claude demo months ago. I figured these things time out after 12 hours.*

Don't count on that. The 12-hour ceiling applies to short-term keys. A long-term Amazon Bedrock API key (a bearer token) lasts until its expiration date, and one with no expiration date never expires.

A long-term key belongs to an IAM user and carries that user's permissions, so look at that IAM user to see what the key can do against Claude in Amazon Bedrock. A demo is in line with AWS's guidance, which recommends long-term keys only for exploration.